`message.Content` in the Claude Go SDK lists the content blocks returned by `client.Messages.New`. After a structured outputs request with a raw JSON schema, the schema-following JSON is the text of an `anthropic.TextBlock` in that list. Range over the blocks, switch on `block.AsAny().(type)`, and pass the block's `Text` to `json.Unmarshal`. The target struct uses `json` tags that match the schema's property names.

```go
type Ticket struct {
	Title  string `json:"title"`
	Urgent bool   `json:"urgent"`
}

for _, block := range message.Content {
	switch variant := block.AsAny().(type) {
	case anthropic.TextBlock:
		var ticket Ticket
		json.Unmarshal([]byte(variant.Text), &ticket)
		fmt.Printf("%#v\n", ticket)
	}
}
```